**Telling the user why a finding got no patch**

A finding that ends as `declined` or `skipped_stale` in the Claude Security plugin for Claude Code comes with a readable sentence on why nothing was written. So that the original advice is not lost, a declined finding may also keep the fix that the report first proposed, for example "Resolve the requested path against the attachments root and reject anything outside it before opening the file." In the `patches.json` working record the explanation is `decline_reason` and the optional advice is `recommendation`.